Work in Claude Managed Agents divides into two parts. Creating and updating agents and environments is the control plane, and starting sessions against a stored agent ID is the data plane. The recommended split leaves only the second part to application code, for example Go code calling `client.Beta.Sessions.New`. Agent and environment definitions live as files under version control, and a command-line tool handles create and update by syncing them. The command that performs this sync is `ant apply`.